**Matching the redirect URI for gateway sign-in in Claude Desktop on 3P**

Okta and similar identity providers require an exact port match, while Entra ID accepts any loopback port. For Entra ID, let Claude Desktop on third-party (3P) pick a free port at each sign-in. For Okta, register `http://127.0.0.1:<port>/callback` and put that port in `redirectPort`. Only where the registered URI takes the form `http://localhost:<port>/callback` should `redirectHost` be `localhost` rather than `127.0.0.1`. Both attributes are part of the deprecated, still functional `inferenceGatewayOidc` object.